A `null` where an expiry time would be means, in a Claude Admin API response, that the API key has no expiration. Any other value there gives the time at which the key expires. A script that schedules key replacement from the output of `client.organization.api_keys.list()` in the Python SDK should handle both cases. The field that carries this information on every key is `expires_at`.